The short-lived AWS credentials files that serve **Test connection**, in the in-app configuration window of Claude Desktop on third-party (3P), have their own location on disk. They don't outlast their purpose: removal happens as the test ends, and also every time the app quits. An administrator looking for that location finds it in the application-data directory under the name `cli-probe/`.